Whenever the token step fails, a podcast transcript editor throws away the code it received and asks the customer to approve paying for Claude usage all over again. During setup, the failure is always `unauthorized_client`, and early customers are tired of repeating the approval.

That restart is often unnecessary. In linked billing on Claude Platform OAuth (in beta), an `unauthorized_client` refusal from the code exchange leaves the authorization code unused. The code lasts 5 minutes, so the developer can correct the app's setup in the Claude Console and exchange the same code again.

A saved Console change can take a few minutes to reach `auth.claude.com`. If the second exchange is also refused, the app should wait and retry. If the code expires before an exchange succeeds, the app sends the customer to approve again.